**Q: I pay for Claude Max by myself. A friend told me to use the "organization export" to get my chats out. Is that right?**

That feature isn't meant for you. The organization data export belongs to Team and Enterprise plans, and even there only the Primary Owner can use it. Individuals on Claude's Free, Pro, Max, or Ultra plans have a separate process for exporting their own data. Anthropic's Help Center describes it in the article "Export your Claude data," at https://support.claude.com/en/articles/9450526. Follow that article as a Max subscriber, and skip any instructions that mention Organization settings.